Structural simulations for a bridge-design assistant take a long time, and the engineer doesn't want Claude's conversation frozen while one finishes. The firm's Claude API organization has zero data retention (ZDR), so she needs to know what a still-running call leaves behind.

Async tools cover this case on `/v1/messages`, through the wait tool or tool results marked `status: "running"`. Their retention depends on one choice. Without a message thread, async tools add no storage of their own and are eligible for Legacy ZDR and the beta Enterprise Frontier Safeguards (EFS) ZDR. With `thread` in the request, the thread's retention applies to the whole conversation, running calls included, and message threads are not ZDR eligible.

To stay within ZDR, she sends the full conversation on each request and omits `thread`. Async tools are not HIPAA eligible in either setup.